Two different skills write to the same Quality Register row in the claude-for-manufacturing plugin: `ncr-writeup`, which creates and updates the row, and `root-cause-capa`, which adds the investigation fields. To show which of them touched the row most recently, and when, the quality register record contract requires a pair of provenance fields that either skill fills in. The skill's name, as a string, goes in `last_written_by`; the time of the write, as a timestamp with zone, goes in `last_written_at`. Neither field is optional.